An invoice for USD 10,000 reaches Owen's cabinet shop with "2/10 net 30" printed in the corner. He has seen the code for years and has never worked out whether it is worth hurrying for.

The code means 2 percent off for paying within 10 days, with the full amount otherwise due in 30. The Payment Run reference of the ap-processor skill, part of Anthropic's Small Business plugin, works this exact case: 2/10 net 30 on a USD 10,000 bill is USD 200 for paying 20 days early.

The skill tells Claude to "Show the dollar value, not the terms code." In a proposed payment, Owen should see a figure such as USD 200 beside the bill. The skill places an early-pay discount worth taking second in the order of a proposal, after bills that are already late and ahead of bills that are simply due soon.